Claude Desktop v19.56994.1, released on 2026-12-22, changed the way Claude starts long jobs in local Code sessions on Windows. The change concerned automatic updates: from that version, an automatic update waits for a long job that Claude started instead of ending it. The release described this for Windows and for Code sessions that run locally on the computer.